When one instance of a Zoom App needs to pass information to another, the Zoom Apps SDK (`@zoom/appssdk`) splits the job across two methods. Linking up with other app instances is handled by `connect()`. Delivering a message to those connected instances is handled by `postMessage()`. This pairing is documented in the zoom-apps-sdk skill, a reference for web apps that run inside the Zoom client, which ships in the partner-built Zoom plugin in the anthropics/knowledge-work-plugins repository.